**Four ways to give Claude context in Claude for Google Workspace, compared**

Claude for Google Workspace, Anthropic's beta add-on for Google Docs, Sheets and Slides, offers four features that add to what Claude has in the open file. Two of them supply material, and two of them describe how the work is done.

| Feature | What the user does | What follows |
|---|---|---|
| Connectors | Turns on a connector to another tool | Context from that tool is pulled into the sidebar |
| Reference files | Drops a PDF, CSV or Office file into the sidebar | Claude reads it alongside the open file |
| Preferences | Tells Claude how they build a model or draft a memo | Claude works that way the next time |
| Skills | Saves a process that works as a skill | The team runs it the same way in Docs, Sheets and Slides |

Connectors and reference files differ in where the material comes from. A connector draws on another tool that the user works with, whereas a reference file is a particular file that the user places in the sidebar by hand.

Preferences and skills differ in how Anthropic describes their use. A preference records a user's own way of working, such as an approach to drafting memos, and Claude follows it on the next occasion. A skill is a saved workflow: once a process has proved to work, it is stored so that the user's team repeats it consistently across the three apps.